A sector analyst supplies a research report projecting a growth rate, but recomputing it from the report's start and end values gives a different percentage. He asks how the deck should handle the gap.

The pitch-deck skill, included in the Pitch Agent plugin of Anthropic's financial-services repository, covers the case where calculations don't match source projections. It instructs Claude to show its calculation methodology, so the analyst can follow the arithmetic. Claude is then to note the discrepancy and its possible causes, with a different base year or a different methodology given as examples. If the difference is material, both values are presented. The last step is to flag the issue to the user for resolution, which leaves the final choice of figure with the analyst.